`anthropic-ratelimit-output-tokens-reset` tells a Claude API client when its output token rate limit is fully replenished, as an RFC 3339 time. It is returned in response headers with two others that concern output. `anthropic-ratelimit-output-tokens-limit` is the maximum number of output tokens allowed within any rate limit period. `anthropic-ratelimit-output-tokens-remaining` is the number of output tokens left before rate limiting, rounded to the nearest thousand.